"No category" is a term used with Claude Code's safety events, the OpenTelemetry `claude_code.safety_event` records sent only by v2.1.307 through v2.1.311. Each event has a `category` attribute that names a check or outcome, such as `"permission_rule"` or `"safety_check"`. A permission prompt has no category when none of those `category` values names the check behind it. An example is the prompt that `default` permission mode shows for an edit inside your working directory. Claude Code v2.1.312 and later don't send safety events.